**Q: How can I tell that we answered a review case, and what we concluded?**

Check the Compliance API activity feed (`GET /v1/compliance/activities`) for `compliance_review_case_responded`. It is recorded when a customer's response closes a review case through the Compliance API. `case_id` is the ID of the case that the response closed, and it is prefixed `rvc_`.

`determination` holds the customer's conclusion on the case as a whole: "no_violation", "violation" or "unspecified". The field is optional, and it is null when the response has no conclusion. Don't read a null as "no_violation", because it only means that the response gave no determination.

```
GET /v1/compliance/activities?activity_types[]=compliance_review_case_responded
```